Tuning appointments at a piano service live in the company's own calendar, and the developer wants the agent to book them, sometimes only after the dispatcher agrees. She wonders how much of this she has to write.

In Claude Managed Agents, functions that run in the client's own code are custom tools. A hand-written TypeScript event loop that serves them depends on two functions from the developer. One executes the tool, for example `callTool(name, input)`. The other obtains a yes or no, for example `approvedByUser(name, input)`. Both take their arguments from the `agent.custom_tool_use` event, which announces the call:

```typescript
// when event.evaluated_permission is "ask"
const approved = await approvedByUser(event.name, event.input);

// when the call is allowed or approved
const text = await callTool(event.name, event.input);
```

For the piano service, `callTool` writes to the calendar and `approvedByUser` shows the dispatcher the proposed booking.